Claude Motion animations can be created from the **Artifacts** tab in three steps:

1. Go to the **Artifacts** tab.
2. Select a Motion template.
3. Describe the animation you want.

Claude then builds the short animation from that description. Claude Motion is available in beta on Team and Enterprise plans, and it can also be started from a chat.